**Q: Memory limits in Claude Managed Agents?**

Anthropic's launch-your-agent skill gives two numbers: at most 8 memory stores per session and at most 10,000 memories per store. A memory store holds knowledge that should accumulate across an agent's runs, such as preferences, past decisions and what worked. Alongside those two caps, the skill keeps memories as small, focused files. It lists all three under question 7 of its founder interview, the question about learning, and instructs Claude to respect them silently while designing the configuration, so a founder may never hear them stated during the interview.